# Notification Hooks and Their Matchers in Claude Code

Hooks are commands that run automatically in response to Claude Code events. One kind, the Notification hook, runs when Claude Code sends a notification. A matcher is a value that filters these hooks by notification type, so that a command runs for one kind of notification only.

The claude-automation-recommender skill, part of the claude-code-setup plugin in the GitHub repository anthropics/claude-plugins-official, includes a hooks reference that lists four available matchers for Notification hooks: `permission_prompt`, `idle_prompt`, `auth_success` and `elicitation_dialog`.

Each of the four fires on a different condition. The `permission_prompt` matcher triggers when Claude needs permission for a tool. The `idle_prompt` matcher triggers when Claude has been waiting for input for 60+ seconds. Successful authentication triggers `auth_success`. The fourth matcher, `elicitation_dialog`, triggers when an MCP tool needs input. MCP servers are the external integrations that the plugin also recommends, such as context7 for docs or Playwright for frontend work.

Most of the skill's hook recommendations start from something found in a codebase, such as a configuration file or a test directory. Notification hooks start from how the person works. The skill's quick reference, a table that pairs what Claude detects with the hook to recommend, has a row for a multitasking workflow, and the recommendation in that row is Notification hooks for alerts. The hooks reference describes the value of permission alerts as "Never miss permission prompts when multitasking" and the value of idle notifications as "Know when Claude is ready for your input".